Lena's Claude Code sessions pause after every file write. Her team has accumulated many automatic scripts, some from plugins, and she has been disabling them one at a time to find the culprit.

The debug log is quicker. In Claude Code v2.1.296 or later, each command hook on a tool event, `UserPromptSubmit`, `SessionStart`, `Stop`, and several other events leaves a timing line when it finishes, whatever it printed. She starts with `claude --debug-file <path>` and searches the log for `Hooks:` lines that end in a duration:

```text
Hooks: PostToolUse:Write [.claude/hooks/log-write.sh] finished with status 0 (31ms)
```

The line gives the event name joined by a colon to the tool name or other matched value, the command in brackets, the plugin if any, how the run ended, and how long it took. Some events, such as `Notification`, `SessionEnd`, and `PreCompact`, log no duration.